Before a community theater's ticket-and-volunteer app adopts Claude, its lone maintainer sketches the jobs ahead: try requests from a terminal, call Claude from the backend, keep the platform setup in code, and reuse some code written for another framework's API.

Anthropic's official tooling for the Claude API comes in four kinds, one per job:

- **CLI:** the `ant` command-line tool handles shell scripting and interactive use.
- **Client SDKs:** these are general-purpose Messages API clients, suited to the backend.
- **Terraform provider:** `anthropics/anthropic` manages Claude Platform resources, such as workspaces and agents, as code.
- **Libraries and integrations:** these packages and compatibility layers expose Claude inside another framework's API surface instead of the Messages API directly.

The maintainer pairs terminal experiments with `ant`, the backend with a client SDK, the setup with Terraform, and the framework code with a library or integration.